**What happens when the money runs out**

A graduate student in ecology pays for his agent runs from a small lab fund. Before launching a long literature review in Claude Managed Agents, he wants to know what happens once the amount he has allowed is used up, and how his script can tell.

The control he needs is a budget, announced by Anthropic on August 7, 2026. A budget on a Claude Managed Agents session is a hard cap on spend, measured at list rates. When the session reaches it, the session pauses and does not start new model requests. The pause carries the stop reason `budget_reached`, so his script can look for that value to learn why work halted. He should enter the amount in cents: a budget of "500" caps the session at $5.